Claude Managed Agents (beta) runs a first session in four steps, listed here with their Python SDK calls:

1. `client.beta.agents.create` creates the agent, which defines the model, system prompt and tools.
2. `client.beta.environments.create` creates the environment, which defines the sandbox where the agent runs.
3. `client.beta.sessions.create` starts a session that references both the agent and the environment.
4. `client.beta.sessions.events.stream` opens the event stream, `client.beta.sessions.events.send` sends a user event, and the application processes events as they arrive.